# Decision guide: how much GitLab access should Claude Tag get?

Claude Tag reaches GitLab with a token that an admin adds as a connector. Four choices shape what that token can do.

**Whose token?** A personal access token from a dedicated service account is the recommended choice. One token covers every group the account joins, and you name the identity that appears on comments and issues. Claude's activity stays attributed to that single identity, and you can revoke or rescope it whenever you like without affecting anyone else's access. Group access tokens and project access tokens are accepted in the same connector field, but each one is limited to its single group or project and shows up under a bot name that GitLab generates.

**Group or project membership?** Group-level membership is usually less work than adding the account to projects individually. It also means that new projects in the group become reachable without another grant.

**Which role?** The GitLab role of the account decides which API calls succeed, so pick the lowest role that covers the work. Reading code and browsing issues and merge requests needs less than creating issues, posting review comments, or acting on pipelines.

**Which token scope?**

| What Claude should do | Scope |
| :- | :- |
| Browse and answer questions, never write | `read_api` (read-only) |
| Create and update issues, post comments, act on pipelines | `api` (read and write) |

A team that only wants Claude to answer questions about its code can therefore pair a low role with `read_api`. A team that wants review comments from Claude needs the `api` scope and a role that permits posting them.